Survey software often has branching logic, where a question leads to follow-ups that have follow-ups of their own. One such product gets `Circular $ref detected` on every request, and its developer is about to abandon scripted lookups for all five tools.

Only one tool has to change. Programmatic tool calling (Claude's code calling tools from a code execution container, `code_execution_20260120` or later) rejects a tool whose `input_schema` contains a recursive `$ref`, but that schema is valid for direct calls. Make the survey-saving tool direct-only by leaving out `allowed_callers` or setting it explicitly:

```json
"allowed_callers": ["direct"]
```

The four lookup tools in the same request keep their programmatic access:

```json
"allowed_callers": ["code_execution_20260120"]
```

With this mix, a supported model such as `claude-opus-5-6` calls the recursive tool directly and the others from code, and the `400 invalid_request_error` goes away without any schema edit.